# Worked Example: Verifying and Handing Over a Fractions Check

Suppose a teacher has asked for a quick check on a fractions standard, and Claude is following k12-check-for-understanding, a skill in Anthropic's k12-teacher-skills repository. A one-item student file and a teacher guide have been written to `$OUTPUT_DIR`.

**Verify (Step 6).** Claude reads the whole of `references/verification.md` and reads both files back. On the slides path it would read back the deck and the guide. Every item then faces two gates: could more than one choice be defended, and is each distractor (wrong choice) one that a real student's reasoning reaches? In this example, one distractor is a value that no line of student reasoning would produce, so Claude replaces it and rewrites the files. Handing over a check that has not been through both gates is what the skill labels a critical failure.

**Close (Step 7).** The teacher hears nothing about that repair. The skill's plain-language rule bars mention of the verification and what it changed, along with formats, file names, templates, and how the documents were made. "I've written two HTML files" is the skill's example of what to avoid. A closing message that follows the rules might read:

> Here's the check and a guide for reading the responses. Is this what you need? I could add a second item on the same idea, or make a constructed-response version.

Two offers is the limit, and each must be specific to this check; a different rigor level is another example that the skill gives. "Let me know if you want changes" does not qualify.

**Follow-up.** The teacher picks the constructed-response version. Claude makes it, rewrites both files, and asks again whether the check fits.